**Q: Does an MCP elicitation need to be tied to anyone in particular, or is it a free-floating prompt?**

It must be tied to someone. The Model Context Protocol 2026-07-28 specification says that servers MUST bind elicitation requests to the client and user identity. An elicitation is a server's request for information from the user, made through the client in form mode or URL mode.

Be careful about where that identity comes from. Servers MUST NOT rely on client-provided user identification without verifying it, because it can be forged. Treating typed input like "I am joe@example.com" as authoritative is incorrect, while relying on MCP authorization to identify the user is correct.